Why does the light under his cursor fade when his hand is still on the mouse? Theo, a hobbyist, sees this in the animated backdrop he built for the Claude Code Desktop app's Code tab. His Claude Code mod (a plugin) has a TypeScript shader file that loops over `pointers` from `claude-code/shader`. The loop sees the mouse, each finger, and, for one second, each pointer that lifted. A mouse that rests for half a second counts as lifted, which explains the fade. Each pointer has `at` (its position), `age`, `down`, and `gone`, which counts from 0 to 1 after it lifts.

```typescript
for (const pointer of pointers) {
  const fade = min(pointer.age * 4, 1) * (1 - pointer.gone)
  light = max(light, fade)
}
```

This fades a pointer in over a quarter second and out as `gone` rises. The `Shader` element requires Claude Code v2.1.326 or later.